**What skill-creator does when creating a skill**

The skill-creator skill, which helps users build skills for Claude, has three listed abilities for creating them. It generates skills from natural language descriptions. It produces a properly formatted SKILL.md, the skill's file, complete with frontmatter. It also suggests trigger phrases and structure. Anthropic lists these under "Creating skills" in its Complete Guide to Building Skills for Claude.